At a property management firm, an agent reconciles rent payments each month by following a written procedure. Whenever a run uncovers a new quirk, such as a bank export with reordered columns, an engineer reads the logs and edits the procedure by hand.

That procedure is a skill: a reusable set of task instructions given to the model. Claude Fable 5 does a good job of updating skills as it works, based on what it learns from the current task. The engineer can ask it to revise the reconciliation skill during the run, so that the lesson about the reordered columns is written in while the task is under way.

This matters especially if the skill was written for an earlier model. Such skills are often too prescriptive for Claude Fable 5 and can degrade output quality, so they are due for refactoring in any case.